`tool_metrics` is the dictionary in which the agent loop of the Claude Cookbook "Tool evaluation" notebook (September 10, 2025, Python, `claude-sonnet-4-6`) records tool usage, shaped as `{tool_name: {"count": N, "durations": [...]}}`. Each call is timed with `time.time()`:

```python
tool_duration = time.time() - tool_start_ts

if tool_name not in tool_metrics:
    tool_metrics[tool_name] = {"count": 0, "durations": []}
tool_metrics[tool_name]["count"] += 1
tool_metrics[tool_name]["durations"].append(tool_duration)
```

`tool_start_ts` is the time taken just before the call. The loop returns this dictionary together with the text of the first text block in the final response.